**Why green is not enough: Step 3 of `modernize-transform`**

The `modernize-transform` command belongs to the code-modernization plugin for Claude Code, published in the anthropics/claude-plugins-official repository. It rewrites one legacy module in a target stack, with tests that prove the new code behaves like the old. Its third step is titled "Prove it, and prove the proof can fail."

The step begins with ordinary test runs. Claude changes into `modernized/$system/$module`, where `$system` and `$module` are the command's arguments, runs the stack's test command, shows the output, and fixes and reruns until the tests are green. Only this module's tests run during iteration; the whole suite runs once before Step 4.

A passing run still has to be counted. Claude reports `equivalence cases executed: N`, since a run that executed zero cases proved nothing. The command states the principle directly: "a suite that is green because everything skipped is not green." For this reason a comparison test must fail, never skip, when its fixture or its legacy oracle (the old behavior it checks against) is missing. An unreachable oracle is a problem for Claude to fix, and the suite is not reported as passing.

The tests must then be shown capable of failing, by means of a canary. Claude temporarily breaks the new code in one small way that matters, such as changing a rounding mode, shifting a threshold by one or flipping a comparison. It confirms that at least one test goes red, restores the code, and records the outcome in the notes in this form:

```
Canary: <the change> → <N> tests failed
```

If no test failed, the tests do not pin the behavior, and Claude strengthens them before going on.